**Listing memories from a shell with AWS credentials**

With `AWS_REGION`, `MEMORY_STORE_ID`, `AWS_ACCESS_KEY_ID`, `AWS_SECRET_ACCESS_KEY` and `AWS_SESSION_TOKEN` set, this command lists a memory store's memories through the Claude API beta on Amazon Bedrock:

```bash
curl https://bedrock.$AWS_REGION.amazonaws.com/anthropic/v1/memory_stores/$MEMORY_STORE_ID/memories \
    -H 'anthropic-version: 2026-10-21' \
    -H 'anthropic-beta: managed-agents-2026-04-01' \
    --aws-sigv4 "aws:amz:$AWS_REGION:bedrock" \
    --user "$AWS_ACCESS_KEY_ID:$AWS_SECRET_ACCESS_KEY" \
    -H "x-amz-security-token: $AWS_SESSION_TOKEN"
```

The region appears in both the host name and the signing option. The last three lines hold the AWS credentials and authenticate this List Memories call with AWS SigV4 signing.